**The `timeout` option (Anthropic Python SDK)**

`timeout` configures how long the Anthropic Python SDK waits on a Claude API request. It accepts a float, in seconds, or an `httpx2.Timeout` object for more granular control. On the `Anthropic` constructor it becomes the default for all requests, and `with_options()` overrides it per request.

```python
import httpx2
from anthropic import Anthropic

client = Anthropic(timeout=20.0)  # 20 seconds

client = Anthropic(
    timeout=httpx2.Timeout(60.0, read=5.0, write=10.0, connect=2.0),
)

client.with_options(timeout=5.0).messages.create(
    max_tokens=1024,
    messages=[{"role": "user", "content": "Hello, Claude"}],
    model="claude-opus-5-6",
)
```